For a single figure covering a member's successful Edit, MultiEdit, Write and NotebookEdit calls in Cowork sessions, read `file_edit_count` inside `cowork_metrics`. It comes from the Claude API's List User Activity endpoint, `GET /v1/organizations/analytics/users`, which serves Claude Enterprise plans and takes a key with `read:analytics` scope. Reporting code should keep null apart from zero: an organization without the file-edit metrics enabled receives null in this field and is never sent 0 as a stand-in.